Somewhere separate has to exist before a self-hosted Claude Managed Agents backup can be test-loaded on Kubernetes. A database administrator, connected to the `postgres` database, makes that place with one statement:

```sql
CREATE DATABASE <database>_restored OWNER <role>;
```

Both placeholders come from your deployment's connection string, which names the database and the role. That string is the value of `migrate.database.url` in the server values file. When `migrate.database.url` has no value, read `database.url` in the same file.